A help desk technician at a manufacturing company hopes to move into security work. Reading slides bores him; he learns better by answering questions, getting a nudge when he is stuck, and checking where he stands. His employer already has a Defense.com portal.

Interactive security training sessions are part of the Defense.com Threat Analysis plugin for Claude, the same plugin that connects Claude to a Defense.com portal for querying open threats. Four of its tools concern these sessions: `start_training_session`, `submit_training_answer`, `get_training_hint` and `get_training_session_status`. Their names follow the steps he has in mind: beginning a session, handing in an answer, asking for a hint and checking the status of the session. He gets them by adding the plugin to Claude from its Claude marketplace listing.